The `usage` block on a Claude API response reports token counts in four fields: `input_tokens`, `output_tokens`, `cache_creation_input_tokens` and `cache_read_input_tokens`. Each count becomes a dollar amount when multiplied by its per-million-token price and divided by 1,000,000, which allows cost to be measured at every turn. This Python example covers input and output for `claude-opus-5` at August 9, 2026 list prices, which are subject to change; the cache fields are added the same way at their own rates.

```python
p = {"in": 5.00, "out": 25.00}
m = 1_000_000
cost = (usage.input_tokens or 0) * p["in"] / m + (usage.output_tokens or 0) * p["out"] / m
```